**Questions and answers: what runs where in Claude Desktop on a cloud provider (beta)**

These answers cover the beta of the full Claude Desktop app for organizations on AWS, Google Cloud, and Microsoft Foundry, as Anthropic described it on June 22, 2026.

**Which service handles inference?**
Inference is the model's processing of a request to generate a reply. When Claude Desktop is used through AWS, Google Cloud, or Microsoft Foundry, it goes through whichever cloud provider the organization has configured.

**Where is conversation history kept?**
Conversation history is stored locally. In Anthropic's words, "Inference goes through the cloud provider you configure, and conversation history is stored locally."

**Where can the Microsoft 365 connector run?**
A connector for Microsoft 365 is able to run entirely on the device.

**How do the cloud side and the local side divide?**
The configured provider is the route for inference. On the local side are the stored conversation history and, when it is run that way, the Microsoft 365 connector.

**What do IT teams have for getting the app to users?**
Anthropic names three tools for deployment. IT teams can use per-user SSO, meaning single sign-on; policy templates for MDM, meaning mobile device management; and an offline installer.